**Q: `managed-settings.json` has our Claude apps gateway settings, and we also push a policy through another channel. Can I copy only `parentSettingsBehavior` over there?**

Copy the whole snippet instead. Claude Code reads `parentSettingsBehavior`, the opt-in for merging settings that Claude Desktop passes, only from the selected managed settings source, and adding any policy key to a source can make it the selected one. Deploy this in the managed settings file, then mirror all of it to any client-side source that outranks the file, such as a macOS managed-preferences plist or a Windows HKLM policy:

```json
{
  "forceLoginMethod": "gateway",
  "forceLoginGatewayUrl": "https://claude-gateway.internal.example.com",
  "parentSettingsBehavior": "merge"
}
```